**Briefing: the Pyvar Regulatory plugin**

Pyvar Regulatory is a plugin listed in the Claude marketplace at claude.com/marketplace/plugins/pyvar-regulatory. Its listing summarizes it in one line: "30 functions: Basel III/IV, FRTB, ICAAP/SREP, MiFID II, EMIR, Solvency II, CRR2". The seven labels after the colon name the regulatory areas that the functions address.

Two similar names are involved. Pyvar Regulatory is the plugin, the item that appears in the marketplace with an "Add to Claude" link. The lowercase, hyphenated name pyvar-regulatory belongs to the skill, the component shown under the heading "What's included". That skill runs pyvar's 30 regulatory-capital functions, and it runs them on the live pyvar.com API.

The skill's description in the listing gives a more detailed account of the coverage than the one-line summary does. According to that description, the functions span:

- Basel III/IV ratios and the output floor
- ICAAP/SREP Pillar 2
- FRTB
- MiFID II
- EMIR/SFTR
- AIFMD/UCITS/Solvency II
- CRR2 buffers

The count of 30 is a total across all of these areas. It appears both in the plugin's summary line and in the description of the pyvar-regulatory skill.